The governance controls that a regulated insurer requires were part of what AIG had in mind for its software engineers. Anthropic's case study on the global insurance organization says that AIG was exploring a deployment through Claude Enterprise paired with those controls. The product that the engineers would gain access to under this arrangement, which remained at the exploration stage, was Claude Code.